RIA Sign, the Claude marketplace plugin for electronic signing via WhatsApp, adds a certificate page to every completed document. That page comes with four elements: an audit trail, an RFC 3161 timestamp, a server signature, and a public verification link. Each document receives its certificate page once it is completed.